**Decision guide: does the Tray iPaaS plugin fit the job?**

Three questions help decide whether Tray iPaaS, a plugin in the Claude marketplace, matches a piece of work. The answers rest on the claims in its listing at claude.com/marketplace/plugins/tray-ipaas.

**Is the Tray workspace in the US region?** Region is the first thing to check. The listing says that the plugin is for Tray workspaces in the US region. A workspace in that region meets the stated condition, and a workspace in any other region falls outside it.

**Does the job involve creating, executing or checking a Tray workflow?** The listing opens with the sentence "Build, run, and validate Tray workflows in natural language." A task that consists of building a workflow, running one, or validating one matches that description, and the user expresses the request in everyday words.

**Does the job involve connectors, authentication or integration tests?** The listing also says that users can research connectors, configure authentication, and test integrations without leaving their AI IDE (integrated development environment). Someone who wants to carry out those steps from inside an AI IDE is asking for what the plugin says it offers.

A US-region workspace plus a yes to either of the last two questions puts the task within the listed scope of Tray iPaaS.